**Q: Once the Descript plugin for Claude has done a rough edit, I believe I can move it into my regular editor. Is that true?**

That's correct, if your editor is Premiere Pro, DaVinci Resolve, or Final Cut Pro. The Descript plugin for Claude can send an editable timeline to any of those three. Its other publish and export options are creating a shareable video link and exporting subtitles in SRT format. The plugin's tool list includes `publish_project`, `export_transcript`, and `export_timeline`.